**Q: We run Claude Code through Amazon Bedrock and I assumed Bedrock never keeps prompts. Is that still true for the default Opus model?**

That assumption doesn't hold for Claude Opus 5.6. In AWS regions that offer it, Opus 5.6 is the Opus model Claude Code uses by default on Amazon Bedrock, and it is classed as a Covered Model. A Covered Model like this one runs only under an Amazon Bedrock data retention mode that keeps your prompts and the model's responses. The one exception is an account that Anthropic or AWS has confirmed can use Opus 5.6 with zero data retention. Without that confirmation, using Opus 5.6 on Bedrock means your prompts and responses are retained.